**How would Claude know a price tool can't report company news?**

The tool's description has to say so. One good example ends by stating that the tool provides no other information about the stock or company. It also requires a valid ticker of a publicly traded company on a major US exchange like NYSE or NASDAQ, promises the latest trade price in USD, and directs Claude to use it when a user wants a specific stock's current or most recent price. This example is `get_stock_price`, a user-defined Claude API tool with one required `ticker` string.